**Q: Claude Fable 5.1 commits too many tests. Should I just ban tests outright?**

Set conditions instead. The recommended prompt for Claude Fable 5.1 permits tests when the task requests them or when the repository already has tests for similar changes, and it limits their size:

```text
Verify your work however you like; scratch scripts and quick checks need not be kept. Commit tests only where the task asks for them or this repository already keeps tests for this kind of change, sized like the neighboring test files — roughly one focused test per stated behavior — and don't turn scratch checks into additional permanent test files. This is about extras only: implement every behavior the task asks for, completely.
```

The model remains free to check its work. The final sentence confines the limit to extras, so every requested behavior is still required in full.